In its opening step, "Understand the Issue", the customer-escalation skill of Anthropic's customer-support plugin tells Claude to parse the input and establish five things: what's broken or needed, who's affected (specific customers, a segment, or all users), how long the issue has lasted, what's been tried, and why it should be escalated now. Claude then applies the skill's "When to Escalate vs. Handle in Support" criteria to confirm that escalation is warranted.